Priya runs platform administration for a company that builds on the Claude Platform. Her manager asks whether the record of what happens in their organization can be pulled by a script, without someone clicking through screens each time.

It can. On March 30, 2026, Anthropic announced that the Compliance API was available on the Claude Platform. The Compliance API gives admins programmatic access to audit logs across their Claude Platform organization. "Programmatic" means that software can request the logs directly, and an audit log is a record of security-relevant events, such as logins or changes to settings.

To get the access, Priya contacts her Anthropic account team to have the API enabled, creates an admin API key, and uses that key to query the activity feed endpoint.